Keeping data, business context, access controls and AI within a single ecosystem is the result of running models where customers' data already lives. For its agentic analytics platform, ThoughtSpot does this by running models like Claude directly against that data inside Snowflake. The tool it uses for this, according to an Anthropic article from September 23, 2026, is Snowflake's inference API.